**Telling Claude which functions it can call**

A developer who wants Claude to call functions from an application, such as one that returns the current time, first has to describe those functions to Claude. With the Claude API, each description is written as a JSON schema, and the schemas travel together as a list in the request. In Python, that list is the value of the `tools` parameter of `client.messages.create()`, passed next to `model`, `max_tokens` and `messages`. Even a single function is passed inside a list, as in this argument, where `get_current_datetime_schema` is the JSON schema of the time function:

```python
tools=[get_current_datetime_schema],
```